Of the six standard managed-agents tools that Anthropic's Go SDK supplies for self-hosting (`bash`, `read`, `write`, `edit`, `glob`, `grep`), `bash` is the one that belongs in a sandbox, because nothing restricts it. The file tools stay within the workdir, account for symlinks, and need no sandbox. Together the six form `agent_toolset_20260401`, and one call returns them as an ordinary `[]anthropic.BetaTool` to trim or add to:

```go
tools := agenttoolset.BetaAgentToolset20260401(env)
tools = append(tools, weatherTool)
```

The function, the workdir/skills `AgentToolContext` and the skill-download helper are in `github.com/anthropics/anthropic-sdk-go/v2/tools/agenttoolset`.